`add_convex_to_existing_project` belongs to the Convex connector, which links Claude to official Convex guidance. It is meant for projects that already exist and are adopting Convex. A call returns installation instructions, client wiring specific to a framework, and guidance on authentication. The output is instructional material; the tool does not modify the project itself.